**I typed "we're launching a new feature, does it need a PIA?" into /privacy-legal:use-case-triage. I assume a one-liner like that is enough to get a classification?**

It isn't. Step 1 of the use-case-triage skill in Anthropic's claude-for-legal privacy-legal plugin tells Claude to ask questions before classifying a vague activity, since labels like "new feature" or "data processing activity" are not enough to decide accurately whether a privacy impact assessment (PIA) is needed. Expect questions about which data categories are involved, whose data it is (customers, employees or third parties), and the purpose. Claude also asks whether the data is newly collected or repurposed, whether a new or existing third-party vendor is involved, whether automated decision-making affects anyone, and whether deployment is internal only, customer-facing or public.